**How can I tell whether someone else's session has async tools?**

*My service picks up Claude Managed Agents sessions created by another team. How do I know if the agent keeps working during tool calls in a given session?*

Read the `async_tools` field, which every session response includes. Checking it is the right move whenever your code handles a session it didn't create, because async tools change how a client must answer calls. One exception needs care: a self-hosted Claude Managed Agents server leaves the field out of its responses. In the Java, C# and PHP SDKs, reading the field against such a server throws an error. If your service is written in one of those languages and may talk to a self-hosted server, don't read it unconditionally.